What should a print shop's prepress agent hold on to between jobs? Its developer, working on Claude Managed Agents, has a whiteboard of candidates and nowhere to put them, because a session's state disappears when the session ends.

The place for them is a memory store (beta), a collection of text documents optimized for Claude and scoped to the workspace. It suits knowledge that an agent will need again in later sessions, and the whiteboard sorts into four typical kinds:

- **User preferences:** one customer always wants matte proofs.
- **Project conventions:** job files are named by order number.
- **Prior mistakes:** the agent once forgot the bleed on a folded brochure.
- **Domain context:** the paper stocks that the shop keeps on hand.

Each item can be saved as a text document, called a memory, which later sessions with that store attached can read.